A secondary school music teacher is writing a handout for colleagues about a Claude add-on that blends a recorded voice with backing audio. A colleague asks what actually comes in the package, and she wants to give exact names.

The add-on is the Song Generator plugin by MegaScenes, and it includes two parts. The first is a connector named Song Generator Megascenes, which is the link to an outside service: it connects to megascenes.com. The second is a skill named `vocal-accompaniment-megascenes`, a set of instructions telling Claude when and how to do the task. The skill applies when someone wants to mix their own voice recording with accompaniment audio and adjust levels.

Her handout can therefore list one connector and one skill, and note that the finished mix is created with MegaScenes and saved in the person's MegaScenes library.